**The `--force` flag: when it applies and what it overwrites**

Passing `--force` to `ant apply` (`ant` CLI 1.30.0 or later) pushes through a plan that was blocked with `This plan cannot be applied:` and `refusing to apply`. Those messages appear when a managed Claude API resource was edited, archived or deleted outside your files, for instance in the Claude Console, or when a deployment was paused or unpaused, including automatically after a failed run. The flag overwrites the edit or creates a replacement. Look for other people's changes beforehand, because they get overwritten as well. A paused deployment stays paused.